**Q: If Claude Desktop gives me a certificate error with our LLM gateway, does that always mean the gateway's own certificate is bad?**

No. In Claude Desktop on third-party (3P), gateway certificate errors have two possible origins: the chain of TLS certificates behind the gateway's address, or a missing client certificate.

The chain covers more than the gateway's own certificate. `SSL certificate verification failed (UNABLE_TO_VERIFY_LEAF_SIGNATURE)`, for instance, can appear when the gateway doesn't send its intermediate certificate or when the device doesn't trust a private certificate authority. On the client side, sessions can fail with `Unable to connect to API (EPROTO)` or `No required SSL certificate was sent` when the gateway requires a client certificate and Claude Code has none.